**Q: My understanding is that a custom agent in Claude Code can get persistent memory through its frontmatter, with a choice of scope. Is that accurate?**

Yes. Claude Code 2.1.33 added support for a `memory` field in agent frontmatter, the settings block at the top of an agent definition. Setting it enables persistent memory for that agent, and there are three scopes to choose from: `user`, `project` or `local`. An agent meant to keep project-scoped memory would include this line in its frontmatter:

```yaml
memory: project
```

To use one of the other scopes, put `user` or `local` in place of `project`.